**Q: Our team has always called Claude through a cloud provider, and I'd assumed Managed Agents only worked on the direct Claude API. Do we have to switch platforms to try it?**

That depends on the platform you use, but the direct API isn't the only option. The Managed Agents API, including cloud environments (`type: cloud` configurations that give each session its own isolated sandbox), is available on three platforms:

- the Claude API
- Claude Platform on AWS
- Claude Models on Google Cloud (Anthropic managed)

If your team is on Claude Platform on AWS or Claude Models on Google Cloud (Anthropic managed), you can use it there. The status is beta on all three, and the required beta header is `managed-agents-2026-04-01`.